**I count three calls in Claude's `tool_use` response: two for my functions and one `web_search`. So three `tool_result` blocks go back, right?**

Two. In the Claude Messages API, you answer only the client `tool_use` blocks, meaning calls to tools that your own code runs. The `server_tool_use` block for `web_search` is a waiting server tool call and gets no `tool_result` from you.

Your follow-up user message holds those two `tool_result` blocks and nothing else, with no text before or after them. Send it after the response's unchanged `content` as an `assistant` message, and keep the same `tools` array. The API then adds your results to Claude's unfinished turn, runs the web search itself, and continues.